**How do I stop Claude Desktop offering my folders to my phone for new sessions?**

Open **Settings > Code** or **Settings > Claude Code** in Claude Desktop and go to the **Use Remote Control from your phone and other devices** dropdown. Two of its choices stop Desktop from offering your folders to other devices for starting new Claude Code sessions: **Off** and **Only continue existing sessions**. They differ in what happens to sessions you start in Desktop. Under **Off**, new sessions don't connect to Remote Control either. Under **Only continue existing sessions**, they still connect and appear on devices signed in to your claude.ai account. The other two choices, **Only start new sessions** and **Continue and start new sessions**, both offer your folders.